**Inference settings covered by `identity_settings_changed`**

In the Compliance API activity feed (`GET /v1/compliance/activities`), the optional `identity_settings_changed` array of a `claude_desktop_deployment_configuration_updated` activity lists, by path and without values, these inference settings of the Claude Desktop deployment configuration when an update adds, changes or removes them:

- the provider itself (`inference.provider`) and its region
- the Vertex AI project
- the Azure AI Foundry resource and tenant
- the Bedrock sign-in account, role and region
- the credential kind
- the AWS region handed to a credential helper program
- the OAuth / OIDC / workforce client ids, audience and billing project